**`plugin_limit_exceeded` in the Claude Tag organization API (beta)**

The error code `plugin_limit_exceeded` belongs to Anthropic's beta Claude Tag organization API and comes with HTTP status 400. It applies when two things are true: the update adds an entry, and the list would then hold more distinct entries than the limit. The limit is counted in distinct entries. Its `details` value is a `BetaPluginLimitExceededErrorDetails` object, whose one field, `error_code`, repeats the code.

```
details: BetaPluginLimitExceededErrorDetails
  error_code: "plugin_limit_exceeded"
```